A latency change earns a place in testing on a Claude API workload in one of three ways: it suits the shape of the workload, the user asked for it by name, or it is newer than the existing guidance on such changes. A change that is left out still shows up, on a separate line next to the reason for its exclusion. Together these make up the levers in and levers out of the measured search plan.